**Skills, memory stores and memories: three resources, two role rules**

Skills and agent memory sit at opposite ends of the role requirements for a login in the Anthropic Terraform provider on the Claude API.

| Resource | Role a login needs |
| --- | --- |
| `anthropic_skill` | At least developer, even to read |
| `anthropic_beta_memory_store` | No developer role |
| `anthropic_beta_memory` | No developer role |

A personal key scoped to a workspace is limited by its owner's role as well, and that limit extends to skills and to reading environments.